By default, an organization using Claude's most capable models has its Sealed Safety Data (prompts, responses, and model reasoning in encrypted form) held in storage that Anthropic manages. Anthropic's automated safety monitoring applies, as it does under Enterprise Frontier Safeguards (EFS, beta), where the data goes to a customer bucket. Flagged Safety Cases are reviewed either by a small, specialized Anthropic team or by the customer's team. This default is called Anthropic managed, and on it review and the key fall under Enterprise Data Controls.